Dispatchers at a courier firm ask an assistant two kinds of things: quick lookups and tangled rerouting puzzles. The developer wrote a table that assigns each question type a fixed number of reasoning tokens, and looks for a switch to turn reasoning off for lookups on Claude Fable 5.1.

Neither control belongs to this model. Claude Fable 5.1 (`claude-fable-5-1`) has a single thinking mode, adaptive thinking, and it is always on. The model itself decides how much to think about each request. Setting a manual amount with `budget_tokens` is extended thinking, a mode of earlier models.

The lever that remains is the `effort` parameter, which steers thinking depth. On the Claude API, Claude Fable 5.1 uses `high` when `effort` is left unset. The developer can replace the token table with an `effort` choice per question type.